**Building a savings forecast for finance. Each notch down in Claude's effort gets the same percentage in my spreadsheet. Reasonable?**

That forecast will overstate the later steps. Savings from lowering Claude's effort saturate stepwise: each step down saves less than the step before it. Variance grows at the same time, so the lower settings bring smaller savings along with less consistent eval results. Replace the flat percentage with measured numbers from your own eval, one per effort level, each taken over multiple runs. Re-verify prompt caching after every effort change before trusting a cost figure, for example by confirming that `cache_read_input_tokens` is nonzero in responses. A lever change can silently break a healthy cache, and the added cost then looks like model behavior.